A graduate student asks a research agent about a company, gets a good answer, and then finds himself retyping the company's name and background in every later question. He assumes each call starts from nothing.

He is using `send_query()` from `research_agent/agent.py`, the Python research module built on the Claude Agent SDK in the Claude Cookbook guide "The one-liner research agent" (September 12, 2025). That function can stay in the same conversation: pass `continue_conversation=True` on the follow-up call.

```python
from research_agent.agent import send_query

result1 = await send_query("What is Anthropic? Only do one websearch and be concise")

result2 = await send_query(
    "What are some of their products?",
    continue_conversation=True,
)
```

The first call opens the conversation. The second reuses it, so "their" can point back to Anthropic with no restatement. For an unrelated topic, he leaves the argument out, and the module resets context for a new conversation.